Getting a proof right and stating it well are two separate steps in Anthropic's math-olympiad skill for competition math. Verification settles correctness first. The verified proof then goes to a dedicated agent that looks for its cleanest statement, so elegance is pursued on a result already established as correct. This later step of the skill, which is part of the claude-plugins-official repository, is the presentation pass, carried out by the presentation agent.